The developer of a reading-list tool wants to save the text of every plain-text page that Claude retrieves, along with its address. She needs to know which fields hold them.

With the Claude API's web fetch tool, a server tool that Anthropic runs, the page comes back in a `web_fetch_tool_result` block. For a text page it looks like this:

```json
{
  "type": "web_fetch_tool_result",
  "tool_use_id": "srvtoolu_01HxbWnMRmbWyMfUtJKC45rA",
  "content": {
    "type": "web_fetch_result",
    "url": "https://example.com/article",
    "content": {
      "type": "document",
      "source": {
        "type": "text",
        "media_type": "text/plain",
        "data": "Full text content of the article..."
      }
    }
  }
}
```

Two `content` objects are nested. The outer one, of type `web_fetch_result`, carries the `url`. The inner one is a `document`, and its `source.data` field holds the page text. Relative to the block, the address is at `content.url` and the text is at `content.content.source.data`. The `tool_use_id` identifies the call that requested the page.